# Choosing credentials for a Claude Platform on AWS upstream

The Claude apps gateway connects to Claude Platform on AWS with the `anthropicAws` provider, available in Claude Code v2.1.198 or later. The upstream has two auth modes, an API key or SigV4 (AWS request signing), and SigV4 credentials can be supplied in two ways.

**If you hold an API key for the platform,** put it in `auth.api_key`. The gateway sends it as `x-api-key`. It is not a bearer token.

```yaml
auth:
  api_key: ${ANTHROPIC_AWS_API_KEY}
```

**If the gateway should sign with the AWS identity it already has,** leave the block empty. The AWS SDK's default credential chain is then used, which is the chain an Amazon Bedrock upstream relies on too.

```yaml
auth: {}
```

**If you want to name the signing credentials yourself,** set both keys. Boot fails when only one of the two is present. You can add `auth.aws_session_token` alongside them.

```yaml
auth:
  aws_access_key_id: ${AWS_ACCESS_KEY_ID}
  aws_secret_access_key: ${AWS_SECRET_ACCESS_KEY}
```

Two points affect the choice. The first is precedence: when an API key and SigV4 credentials are both configured, the API key wins. A team moving to SigV4 has to remove `auth.api_key`, or the key remains in use.

The second concerns reusing a Bedrock role. Sharing a credential chain with the Bedrock upstream doesn't mean sharing authorization. Claude Platform on AWS runs in an AWS account separate from Amazon Bedrock, and its SigV4 requests are signed for its own service name, `aws-external-anthropic`. An IAM role scoped to Bedrock doesn't authorize those requests, so `auth: {}` on a gateway whose identity has only Bedrock permissions is not enough.